**The counterparty diligence memo**

The counterparty diligence memo in Anthropic's ip-legal cease-desist skill is a short in-chat block shown for user sign-off before a cease-and-desist letter is drafted. It covers seven items: legal entity, size and resources, IP portfolio, litigation history, counsel, DJ-plaintiff risk (the risk that the recipient files for a declaratory judgment) and relationship risk. Below those items, the memo lists each automatic escalation from the practice profile that the diligence triggers, and it closes with questions under "Confirm before I draft".